Code that calls a regional or multi-region endpoint on Claude Models on Google Cloud (Google managed) has an extra question to answer during a migration: which location does the new offering use? Whatever endpoint it calls today, migrating code should also have every feature that it relies on compared with the destination's feature support. Both checks are part of moving to Claude Models on Google Cloud (Anthropic managed), and they come before the test request that confirms your setup.